When Tomás, who automates grade entry for a school district, removes old images from his agent's history, the next request sometimes costs far more than usual. He wonders whether one edit has to wipe out all his savings.

It doesn't have to. According to Anthropic's "Best practices for computer and browser use with Claude" (May 13, 2026), spreading prompt cache breakpoints across several recent positions in a computer use conversation gives graceful degradation. The newest breakpoint can be invalidated by an image prune, by a compaction (replacing history with a summary), or by a change to tool definitions. When that happens, an earlier breakpoint can still hit, so the prefix up to it is read from cache instead of being paid for at full input cost. Anthropic suggests up to three breakpoints on the most recent tool results.